A teacher is happy for Claude to search his OneDrive, wants to confirm any file edit, and never wants it sending mail. The Microsoft 365 connector's **Tool permissions** handle this tool by tool. He goes to his connectors at claude.ai/customize/connectors/yours, selects **Microsoft 365**, and finds **Tool permissions**. For tools that make changes he selects **Needs approval**, and for the one he wants off entirely he selects **Blocked**. A third option, **Always allow**, where he can choose it, lets Claude use a tool without asking until he selects **Needs approval** again. One caution applies: when the message box's **Permission mode** is **Auto**, Claude can use a **Needs approval** tool without asking unless an automated check flags the action as risky. On Team and Enterprise plans, an Owner or Primary Owner can limit these choices.